A physiotherapist named Tomás suspects that most new patients find his clinic by searching on their phones, but he has no numbers. How many people saw the listing, how many rang, and what did they type to find him?

The Windsor.ai for Local Business plugin in the Claude marketplace reports on these questions. Working through Windsor.ai, it covers Google Business Profile, the listing a business has on Google. It reports views on Search and Maps, calls, direction requests, website clicks and bookings, as well as the search keywords that find each location. Reviews, ratings and reply rates are part of the reporting too. From Claude, Tomás can see which keywords lead to his clinic, how many callers and direction requests the profile brought, and his reply rate on reviews.